Liteparse (`@llamaindex/liteparse`) is the extractor that the Contract Reasoning skill in Anthropic's Claude for Healthcare plugin needs for scanned PDFs and for any DOCX, XLSX or PPTX file. It is installed from the plugin's documents server folder:

```
cd <plugin>/servers/documents && npm install
```

A corpus made only of text-layer PDFs works without it. Liteparse is the skill's only extractor that can OCR. On a scanned page, `pdftotext -layout` returned 0 characters when measured, so without liteparse a scanned contract is filed as unreadable and drops out of every answer.